**How close to production should an eval runner get when it calls my Claude app? I'm nervous about running it a few hundred times.**

As close as possible while staying safe to run N times in a row. There are three options, and you pick whichever best meets that test:

1. Call the app's real entry point directly.
2. Hit the real prod API or endpoint with test or mock user IDs. The code path is real, but activity is attributed to a test account, which keeps it isolated and easy to clean up.
3. Call a thin test-mode wrapper around the entry point that mocks only prod-touching dependencies, such as DB writes, outbound emails and external side effects, leaving everything else real.

Rebuilding the Claude API call by hand isn't among them.